Half a label out of 20 was the entire spread in accuracy across four ways of running a triage agent on Claude Sonnet 5, while their session costs differed. Anthropic's August 2026 test gave 14.7 labels to sessions edited on the request that set off compaction, which summarizes the conversation, and 14.2 to the other three arms: unedited, edited mid-session, and edited just after compaction. What varied was whether and when two cache-breaking changes were made, a switch of effort level and one added tool.